Permissions in Claude Cowork work the same way as in chat. You control which MCPs you connect to Claude, how often they ask for permission, and Claude's internet access. One caveat concerns Auto mode, where Claude keeps working while an automated check reviews actions: tools set to "Needs approval" can run there without asking you. Carefully assess how much you trust an MCP or a website before extending access beyond Claude's default settings.